**Organization-provided skills and MCP servers missing from a session**

If your organization manages Claude Code, you can end up in a troubleshooting session where its managed skills, `CLAUDE.md` files, and MCP servers are absent. Force-enabled plugins lose their skills, agents, commands, and MCP servers in that same session, while the policy in managed settings continues to apply. This mix is the expected result of launching with the flag that disables customizations, `claude --safe-mode`.